A PHP site for a driving school generates lesson recaps through a reseller's gateway that reads `X-Api-Key`. The developer put the key in the client's `extraHeaders`. Ordinary calls pass, but calls under `$client->beta` reach the gateway without it.

A request with its own `extraHeaders` replaces the client's, and every `$client->beta` endpoint that needs a beta header has them. Client-level `extraHeaders` must not be used for the key. The Anthropic PHP SDK for API version `2026-10-21` sends the key as `Authorization: Bearer <key>`, and a middleware, a function that edits the request before handing it to `$next`, moves it back:

```php
use Anthropic\Client;
use Psr\Http\Message\RequestInterface;
use Psr\Http\Message\ResponseInterface;

$sendXApiKey = fn (RequestInterface $request, callable $next): ResponseInterface => $next(
    $request->withoutHeader('Authorization')->withHeader('X-Api-Key', $apiKey)
);

$client = new Client(apiKey: $apiKey, requestOptions: ['middleware' => [$sendXApiKey]]);
```

The middleware is registered through `requestOptions` when the client is built.